**Q: How many API calls does it take, end to end, to get a Claude Managed Agents session using an MCP server from Go?**

Two, assuming your environment and vault already exist. Managed Agents lives under `client.Beta` in the Go SDK, and the work splits like this:

1. `client.Beta.Agents.New` creates the agent. It declares the MCP server (a name and a URL) in `MCPServers` and adds that server's toolset to `Tools`. Authentication stays out of this call entirely.
2. `client.Beta.Sessions.New` starts a session for that agent and attaches, through `VaultIDs`, the vault or vaults that hold credentials for the server's URL.

A vault is the store where MCP credentials are kept. Agents are persistent, so run the first call once during setup and save the agent ID; only the session call belongs in your request path.